A graduate student runs several small published pages for his lab. He is checking whether a plugin for Claude can handle housekeeping: picking which project to work on, shelving an old one, labeling, stopping a build, or looking something up in documentation.

The Spacefast plugin's listing in the Claude marketplace includes tools whose names match these chores. Spacefast calls the things a team publishes and manages Spaces. The list has `choose_space`, `archiveSpace` and `addSpaceLabel`, along with `cancelBuild` and `askDocs`. It also includes three longer names: `applySpaceRuntimeChanges`, `analyzeSpaceSourceConnection` and `acknowledgeSpaceContentSync`.

One detail matters if he copies the names into his lab notes. Of these eight tools, `choose_space` is written in lowercase with an underscore, while the other seven join their words with capital letters, as in `archiveSpace`.